Keeping cache hits across a conversation with Claude Haiku 4.5 depends on sending the same thinking budget every time; going from 4,000 tokens to 8,000 on a later request makes the cached messages miss. Cache pre-warming is off the table too, since no budget is allowed on a request that sets `max_tokens` to 0. Both limits come from extended thinking, the deprecated Claude Messages API mode configured with `budget_tokens`.